**Code review question: a teammate's PR removes `subagents` from our agent's Terraform and is titled "stop delegation." Should I approve it?**

Not as written, because it won't stop delegation. In the Anthropic Terraform provider, removing `subagents`, `workflows`, or `advisor` from the `multiagent_20261001` object of an `anthropic_beta_agent` (the Claude Managed Agents type, which calls a beta API) leaves the agent with whatever value it already has. An agent that has subagents enabled would keep them enabled.

Ask your teammate to keep the setting and write `disabled = {}` inside it:

```hcl
multiagent = {
  multiagent_20261001 = {
    subagents = { disabled = {} }
  }
}
```

The other two settings are turned off the same way, as in `workflows = { disabled = {} }`.